# The opening sequence of the legal-clinic cold-start interview

The legal-clinic plugin, in Anthropic's claude-for-legal GitHub repository, is configured through a skill called cold-start-interview. Before the interview proper, the skill directs Claude through these steps.

**The install scope check, before orientation.** If the working directory is inside a project rather than the user's home directory, Claude is to warn once that the plugin may be project-scoped and therefore able to read only files in that directory. The user then confirms one of two routes: continue with project scope and move files into that folder, or pause and reinstall user-scoped as QUICKSTART.md describes. When the working directory is the home directory, the check is skipped silently.

**The preamble, shown before the interview starts.** It is held to 3-4 short lines. It states that `legal-clinic` is for supervising attorneys setting up a law school clinic and onboarding students, and it sends anyone outside that area to `/legal-builder-hub:related-skills-surfacer`.

**The choice of quick or full.** The preamble ends by asking which setup the attorney wants. The quick option takes about 2 minutes and covers practice area(s), jurisdiction and the basics of the supervision model, with working defaults for client-letter format, IRAC scaffolding and deadline cadence. Everything it does not ask about is written to the config with a `[DEFAULT]` marker.

**The orientation, after the choice.** Claude explains in its own voice what the plugin maintains: a clinic profile holding practice areas, the supervision model and house templates; per-case files holding intake, deadlines, a comms log and handoff memos; and a supervisor review queue. It then announces Part 0, which covers who is running the setup and the ethical preconditions.